Automatic deletion in Claude Desktop differs from deletion by a user in its effect on the SSH host. When a user deletes a remote session that works in a folder created by the host's `WorktreeCreate` hook, Claude Desktop 19.28495.1 or later runs a host-side hook that can delete the folder, except for a Git worktree with uncommitted changes. Automatic deletion does not invoke that hook, which is named `WorktreeRemove`.